**Our tooling already generates Claude Desktop profiles for Windows and Mac, with arrays escaped into strings. I was told Linux only takes real JSON, so must I rewrite all those values?**

You don't have to. The Linux managed file for Claude Desktop on third-party (3P), `/etc/claude-desktop/managed-settings.json`, is real JSON, so array- and object-typed keys use native JSON values:

```json
{ "inferenceCustomHeaders": { "X-Tenant-Id": "acme" } }
```

String-encoded values are accepted as well:

```json
{ "inferenceCustomHeaders": "{\"X-Tenant-Id\":\"acme\"}" }
```

That means a profile generated for another platform can be reused. Keep the keys at the top level of the file, named exactly as in the configuration reference.